**Our MCP tunnel's connect token expires next month, and claude.ai won't let our Owner make another. The tunnel works today. How urgent is this?**

Deal with it before that expiry date. If the Owner sees "Creating tunnel tokens is turned off for this organization", the cause is your Claude Enterprise organization's setting for allowing new API keys, which both connect tokens and setup tokens follow. Tokens that already exist keep working until they expire, which is why nothing has broken yet. Ask your Anthropic account team how to allow new API keys now, so that a replacement can be created before the current connect token runs out.